**Q: I saw `BetaToolRunner` in the Anthropic Go package and took it to be the Go edition of the Agent SDK. Same thing under another name?**

They are different things. The Agent SDK is not yet available for Go. `BetaToolRunner` belongs to the Claude API Go SDK (`github.com/anthropics/anthropic-sdk-go/v2`), where it supports tool use, meaning that Claude can call tools you provide. That support is in beta.

The Go SDK covers two areas: the Claude API itself, such as sending messages with `client.Messages.New`, and beta tool use with `BetaToolRunner`. A Go design that needs only those can proceed on the Go SDK, with the beta status of tool use taken into account. A design that depends on the Agent SDK has no Go version to build on yet.